**Two ways to improve a Claude Cowork draft**

An example file and an uncertainty request each improve what Claude Cowork produces, such as a performance review draft. Dropping an example that the user likes into the working folder leads Cowork to match its structure and voice. Adding "flag anything you're not confident about" to the prompt marks the uncertain spots, so the user knows where to look first when reviewing the result.